A podcast network wants listeners to ask questions about an episode. The developer has been cutting each transcript into fragments and guessing which ones to send to Claude, worried that a whole transcript would slow every answer.

Prompt caching on the Claude API removes the reason for that workaround. Complete long-form material, images included, can go into the prompt without increasing response latency. Entire books, papers, documentation sets, and podcast transcripts can be embedded so that users query them directly.

In a Messages API request, the developer places the full transcript at the beginning of the prompt, adds `"cache_control": {"type": "ephemeral"}` to its last block, and puts the listener's question afterward. Follow-up questions that send the identical transcript within the cache lifetime, 5 minutes by default, read it from the cache.